`cursor: null` in a delivery from an MCP server shows that the event type does not support replay, which SEP-3415 (MCP Events extension, Final, created 2026-10-05) makes optional per event type. A server MAY return it in a poll result, a push `notifications/events/event` or `notifications/events/active`, or a webhook payload. The usual cause is a push-only upstream with no addressable history. The client MUST NOT try to persist the value or replay from it. When it reconnects or resubscribes, it sends `cursor: null` to start from now and accepts that events in the gap are unrecoverable.